**Where a cache write lands in Claude prompt caching**

A cache write in Claude prompt caching occurs only at the block marked with `cache_control`. For that reason, one breakpoint at the end of the static content is sufficient in most cases: set on the last block that stays identical across requests, it creates an entry that every subsequent request reads. When a later block varies per request, such as a timestamp or the incoming message, the breakpoint stays ahead of it. A marker on the changing block writes a fresh entry each time and never hits.